Registration of the Claude Code `claude-cli://` handler, which opens deep links in a terminal, writes only to user-level locations. The location depends on the platform:

- macOS: `~/Applications/Claude Code URL Handler.app`
- Linux: `claude-code-url-handler.desktop` under `$XDG_DATA_HOME/applications`, which defaults to `~/.local/share/applications`
- Windows: `HKEY_CURRENT_USER\Software\Classes\claude-cli`